To tell whether an Anthropic OpenTelemetry destination has had a good delivery since its last failure, compare two timestamps: a `last_success_at` that comes after `last_error_at` means that it has. The comparison is needed because success does not erase the recorded failure, whose message `last_error` and time `last_error_at` are always updated as a pair. All three values are read-only and sit in `delivery_health.traces` on `anthropic_beta_telemetry_destination`, a resource of the Anthropic Terraform provider.